Order matters when a Rust program extends a Claude API conversation with tool results: the reply that asked for the tools is added first, and the results come after it in a user message. Since the parameters grow and the reply is replaced on every pass, the Anthropic Rust SDK (beta) pattern uses `let mut params` and `let mut reply`. The condition that keeps the passes going is `reply.stop_reason == Some(StopReason::ToolUse)`, and each pass ends like this, with `results` holding the answers to the tool calls:

```rust
params = params
    .add_message(reply)
    .add_message(MessageParam::user(results));
reply = client.messages().create(&params).await?;
```